**The default egress mode of `cma-sandboxes`**

In its default mode, `cma-sandboxes` uses network policies that allow each sandbox onto the public IPv4 internet and block three kinds of destination: private address ranges, the cloud metadata server, and the addresses listed in `egress.clusterCIDRs`. The Helm chart runs self-hosted Claude Managed Agents (beta) sessions on Kubernetes, one pod each. Clusters other than Google Kubernetes Engine (GKE), and GKE clusters without Dataplane V2, have no other mode.

```yaml
egress:
  clusterCIDRs:
    - 203.0.113.10/32     # your cluster's Kubernetes API endpoint
```